The exit multiple method is Method B for terminal value in the Discounted Cash Flow (DCF) guidance of the initiating-coverage skill's valuation reference, found in Anthropic's financial-services repository. The exit multiple is based on current trading comps, meaning how similar companies are valued in the public markets, and the reference says the method is more appropriate for cyclical businesses.

```
Terminal Value = EBITDA(final year) × Exit Multiple
```